A father helping his daughter plan her budget for the school year hears that she wants to spend time leading AI events on campus for Anthropic. He has two questions: will it cost her anything, and will she be paid?

Under Claude Campus Ambassadors, Anthropic's program for student leaders, there is nothing to pay. It is free to apply and free to participate. As for payment, all selected campus ambassadors receive a USD3,600 cash stipend, subject to program terms. The amount does not change with level of study: undergraduates leading a Claude Builder Club, master's students leading Claude Campus Conversations, and PhD students or postdocs leading Claude Science workshops are all offered USD3,600. The stipend goes only to those who are selected, so the daughter should not count on it at the application stage. The program is closed for Fall 2026.